**Streaming a progress update**

A progress update, the note that supported models such as `claude-opus-5-6` write before a tool call, streams from the Claude API as a `thinking` block. It sends `thinking_delta` events and then a `signature_delta`, all before the tool call's block opens. With `display: "updates"` (beta `thinking-display-updates-2026-08-18`), treat a block as an update once one of its deltas has text. A pause of several seconds before an update is normal.

```sse
event: content_block_start
data: {"type":"content_block_start","index":1,"content_block":{"type":"thinking","thinking":"","signature":""}}

event: content_block_delta
data: {"type":"content_block_delta","index":1,"delta":{"type":"thinking_delta","thinking":"Tokens in auth.py last an hour. Checking whether session.py refreshes them."}}

event: content_block_delta
data: {"type":"content_block_delta","index":1,"delta":{"type":"signature_delta","signature":"Es8CCkYICxIM..."}}

event: content_block_stop
data: {"type":"content_block_stop","index":1}
```